A QA team's agent clicks through a desktop app and files bugs with a custom `file_bug` tool. Sample inputs were added to `file_bug`, and now the lead wants to attach samples to every other tool in the request as well, the desktop-control one included.

On the Claude API, such samples go in `input_examples`, a tool-definition field that shows Claude how to call a tool. The field works on user-defined tools, such as `file_bug`, and on Anthropic-defined client tools, which Anthropic specifies and the application executes. It does not work on server tools, or on the computer use and browser use toolsets.

The team therefore keeps `input_examples` on `file_bug` and leaves it off the computer toolset entry, `{"type": "computer_toolset_20260801"}`. Any server tool in the request also goes without examples.